The Claude Code Migration Kit's 00b judge-setup prompt opens its instructions to Claude with "Use a workflow." and then lays out three steps for building the judge, the harness that evaluates original and ported code on equal terms. Step one, "Categorize", sorts the existing tests. Step two, "Rewrite for portability", converts them to run on both implementations. Step three, "Validate the judge against known answers", tests the harness itself.